Keep it, rename it, or fix its description: these are the three verdicts that can be attached to a WebMCP tool which a web page already registers. A site owner who wants such a verdict on each existing tool of a public HTTPS page finds it in a build plan for AI agent readiness. The plan comes from the WebMCP Evaluator plugin in the Claude marketplace, and the part holding the verdicts is titled "Registered tools."